Seven things are gathered when a matter is opened in Anthropic's ip-legal plugin (claude-for-legal repository): who is represented, who is on the other side, what type of matter it is, its confidentiality level, 2–5 sentences of key facts, any overrides to the practice posture for this matter, and the slugs of related matters. The other side can be several parties, and a watch-triggered matter may list "unknown third-party infringer". The matter-workspace skill collects these in the intake interview run by `new <slug>`.